Each morning a bicycle repair shop pastes its whole spare-parts spreadsheet into the prompt so that Claude can tell customers what is on the shelf. By noon the counts are stale, although the shop's software already has a stock lookup function.

Tool use (function calling) on the Claude API replaces the pasted list. The developer describes the function as a tool with an `input_schema` and passes it in the Messages API request. In Python:

```python
tools = [{
    "name": "check_part_stock",
    "description": "Get the current stock count for a bicycle part.",
    "input_schema": {
        "type": "object",
        "properties": {"part": {"type": "string", "description": "Part name"}},
        "required": ["part"],
    },
}]
response = client.messages.create(
    model="claude-opus-5-6",
    max_tokens=1024,
    tools=tools,
    messages=[{"role": "user", "content": "Do you have brake pads in stock?"}],
)
```

Anthropic does not run this function. When Claude returns a `tool_use` block, a structured call naming the tool and its arguments, the shop's application runs the lookup and sends the output back in a `tool_result`.